A help desk technician named Lena receives a ticket with a screenshot. A developer's terminal showed a Claude Code feature at startup, yet using it produced an error. The developer suspects a broken install and asks for a reinstall.

The explanation lies in the organization's configuration. The company has Zero Data Retention (ZDR) enabled for Claude Code on Claude for Enterprise, and ZDR automatically disables features that need prompts or completions stored, such as Remote Control, cloud sessions and `/feedback`. These features are blocked in the backend no matter what the client displays. A disabled feature can therefore still be visible in the Claude Code terminal during startup, and attempting to use it returns an error indicating that the organization's policies do not allow that action. Lena can reply that this is the expected behavior under ZDR.